Claude Code v2.1.236 changed what `Enter` does when the command menu shows a near match for the `/` name you typed. In versions before v2.1.236, pressing `Enter` ran the near match, so the typo `/hepl` executed `/help`. From v2.1.236, submitting that typo in an interactive terminal session runs nothing and produces `Unknown command: /hepl. Did you mean /help?`.